Lifecycle rules on a bucket that you build yourself for Enterprise Frontier Safeguards (beta) customer-owned storage on Amazon S3 must be copied from the CloudFormation template that the Claude Console provides, with no rule of your own added. Copy the template's S3 Inventory configurations and bucket policy too. **Test setup**, run from the **Connect storage** dialog, fails in two cases: one of the template's required rules is missing, or the bucket has another rule that expires objects.